**What does the Remember plugin cost to run each time it saves a session?**

According to the plugin's listing on the Claude marketplace, the typical cost is less than $0.01 per session save, so under one cent. The listing calls this figure typical, which makes it a usual amount and not a guaranteed cap. Remember is the plugin that gives Claude Code continuous memory: it captures your sessions automatically, has Claude Haiku summarize them into daily buffers, and reloads relevant context when you begin a new session.